**Can I write `response.stop_details.fallback_credit_token` directly after every Claude call in Python, or is that unsafe?**

Guard it first. Confirm that `stop_details` is present, then that its `type` is `"refusal"`, and read the fallback credit fields only after both checks pass:

```python
details = response.stop_details
if details and details.type == "refusal":
    token = details.fallback_credit_token
    try_continuation = details.fallback_has_prefill_claim is not False
```

`fallback_credit_token` holds the token that gets a retry on another model billed at cache read prices. Check that it has a value before building retries around it. `fallback_has_prefill_claim` tells you whether to try continuing the partial response. Some cloud platforms can leave that flag out, so only an explicit `false` rules out the continuation. Fallback credit is in beta, and requests use `client.beta.messages.create` with `betas=["fallback-credit-2026-07-01"]`.